**Q: During Cowork setup it had me install a "plugin." What's in one, and why does setup bother with it?**

In Claude Cowork, a plugin is a package built for a role. It bundles three kinds of things: skills, connectors (the links to tools and services that Cowork works with), and slash commands (commands that you call up by typing `/`). The guided setup, started with `/setup-claude`, asks for your role and installs a plugin matched to it. The purpose is that when setup finishes, you have a starting point for real work instead of an empty session.